**Self-test: true or false on Claude preserved thinking**

On models such as Claude Fable 5.1 and Opus 5.5, a replayed `thinking` block must match the system prompt, tools and messages that preceded it. A behavior field chooses `drop_block` (lose the block) or `error` (fail the request).

**1. Only the Claude API runs the check.**
False. It also runs on Amazon Bedrock, Claude Platform on AWS, Google Cloud and Microsoft Foundry. Beta header names are the same wherever a beta is offered, but each beta's page lists its platforms.

**2. A mismatched batch item fails by default.**
False. While the field is unset, the Message Batches API drops failing blocks or, on some models, can let them through, and omits the diagnosis header. Failing requires an explicit `"error"`.

**3. After client-side compaction, `drop_block` keeps more reasoning than stripping the retained turns' thinking.**
False. Both lose the same reasoning. One is an explicit strip, the other a single field.

**4. A revised tool can be introduced append-only under the `mid-conversation-tool-changes-2026-07-01` beta.**
True, but only under a new name, because `tool_addition` works by reference and cannot redescribe an existing tool. Declare the new name with `defer_loading: true`, announce it with `tool_addition`, and withdraw the old one with `tool_removal`.

**5. `model_binding_mismatch` entries reveal a harness bug.**
False. They appear after a switch to a model that cannot read earlier blocks, and they are expected, unbilled and not a 400 in any test to date. Count that lost reasoning apart from `prefix_binding_mismatch`, the only metric for harness edits.